**The `sentry-api` skill's rule on untrusted event values**

The `sentry-api` skill, part of the `sentry` plugin in Anthropic's claude-tag-plugins repository, treats values taken from Sentry events as untrusted. Its endpoint reference instructs Claude to build the issue search query or the request body with `jq`, following the pattern shown in the skill's `SKILL.md`. It says never to build them by retyping those values into a command.